Nothing reaches the Claude Messages API when Python code builds a message thread helper (beta; `anthropic` 2.2.0 or later). Traffic begins with the first user turn, which opens the server-side thread, and later turns extend it. Replies are read like any other message. The builder is `client.beta.messages.thread`, the per-turn method is `send`, and adding `cache_control={"type": "ephemeral"}` to the builder call would cache each turn.

```python
import anthropic

client = anthropic.Anthropic()

thread = client.beta.messages.thread(  # no request yet
    model="claude-opus-5-6",
    max_tokens=16000,
    system="You are a cooking tutor.",
)

thread.send({"role": "user", "content": "I want to bake bread."})  # creates
reply = thread.send({"role": "user", "content": "Which flour?"})  # continues

for block in reply.content:
    if block.type == "text":
        print(block.text)
```